**Why two active-time numbers on one session disagree**

A Claude Managed Agents session that runs threads concurrently can report two different active durations. If three threads work through the same 20 seconds, adding up each thread's time gives 60, while counting the overlap once gives 20. The per-thread sum is `stats.active_seconds`. The figure for time with one or more threads running is `usage.active_seconds`. That second field belongs to the cumulative `usage` object, which also reports token counts and, under `server_tool_use`, the number of web search and web fetch requests.